# How to connect an MCP client with OAuth Client Credentials

A Model Context Protocol (MCP) client that uses the OAuth Client Credentials extension to authenticate without a user must do four things. This walkthrough uses a JWT assertion, a token that the client signs to prove its identity.

**1. Declare support.** The extension goes in the client's per-request capabilities, under `params._meta` of the JSON-RPC request:

```jsonc
{
  "jsonrpc": "2.0",
  "id": 1,
  "method": "...",
  "params": {
    // Other fields...
    "_meta": {
      // Other fields...
      "io.modelcontextprotocol/clientCapabilities": {
        "extensions": {
          "io.modelcontextprotocol/oauth-client-credentials": {},
        },
      },
    },
  },
}
```

**2. Obtain an access token.** Before connecting to the MCP server, request a token from the authorization server with the client credentials grant. For a JWT assertion, the request is `POST /token` with four parameters:

```
grant_type=client_credentials
client_assertion_type=urn:ietf:params:oauth:client-assertion-type:jwt-bearer
client_assertion=<signed JWT>
resource=<MCP server URI>
```

The authorization server replies with an `access_token`.

**3. Include the token.** HTTP requests to the MCP server carry it as a Bearer token in the `Authorization` header:

```
Authorization: Bearer <access_token>
```

**4. Handle token refresh.** Tokens issued through the client credentials grant typically have shorter lifetimes than tokens delegated by a user. The client needs refresh logic that obtains a new token before the one in use expires.

Two different servers are involved in these steps. The signed JWT goes to the authorization server in step 2, and the access token that comes back is what the MCP server receives in step 3.